**Q: Each of my Claude API requests opens with a different customer ticket, fully unique from the first line. I turned on caching and never see a cache read. What did I misconfigure?**

Nothing is misconfigured; this workload has nothing to cache. Prompt caching is a prefix match, meaning a request can only reuse content that starts identically to an earlier request. If the first 1K tokens differ every time, no reusable prefix exists.

Adding `cache_control` in that situation is a net cost. Every request pays the cache-write premium, and no later request reads the entry back. Leave the marker off.

The picture changes only if the requests share a large fixed portion, such as instructions or few-shot examples. That shared content can go first, with the breakpoint at its end and the varying ticket after it.